If a coding assistant's activity feed showed remarks before each tool call on Claude Opus 5, it was reading `text` blocks. After a move to Claude Fable 5.2, the feed has to read the non-empty `thinking` blocks that sit between `tool_use` blocks, because the remarks now arrive there as progress updates, at most one per tool call. What those blocks contain is chosen with `thinking.display`. Choose `"summarized"` for updates plus reasoning, or the beta value `"updates"` for updates alone.